# Questions and answers for developers integrating with Claude Code (2.1.49 to 2.1.63)

These answers cover changes to Anthropic's Claude Code that matter to SDK callers and automation authors.

**How can an SDK consumer learn what a model supports?**
Version 2.1.49 extended SDK model info with `supportsEffort`, `supportedEffortLevels` and `supportsAdaptiveThinking`, so that consumers can discover model capabilities.

**Why did early telemetry events lack account metadata, and what fixed it?**
A race condition was the cause. Version 2.1.51 eliminated it by letting SDK callers supply account info synchronously through `CLAUDE_CODE_ACCOUNT_UUID`, `CLAUDE_CODE_USER_EMAIL` and `CLAUDE_CODE_ORGANIZATION_UUID`.

**Must a hook run a shell command?**
No. HTTP hooks, added in 2.1.63, can POST JSON to a URL and receive JSON instead. That release also bundled the `/simplify` and `/batch` slash commands.

**What does simple mode include?**
Simple mode (`CLAUDE_CODE_SIMPLE`) had the Bash tool and gained the file edit tool in 2.1.49. One release later, 2.1.50 made it also disable hooks, MCP tools, attachments and the loading of CLAUDE.md files.

**When did Remote Control get a subcommand for external builds?**
The `claude remote-control` subcommand came in 2.1.51 and enabled local environment serving for all users. The 2.1.58 entry reads "Expand Remote Control to more users."

**Is there a command that shows which agents are configured?**
Yes. Version 2.1.50 added a CLI command that lists all configured agents:

```bash
claude agents
```

The same release added `startupTimeout` configuration for LSP servers and gave Opus 4.6 in fast mode the full 1M context window.